**Timeline: One Matter from Opening to Archive**

This sequence follows a matter through the matter-workspace skill of the regulatory-legal plugin in Anthropic's claude-for-legal repository, which gives each engagement its own folder. The slug `acme-msa-2026` is one of the skill's own examples and follows its rule that slugs are lowercase with hyphens.

**Opening.** The practitioner runs:

```
/regulatory-legal:matter-workspace new acme-msa-2026
```

The skill's instructions have Claude check first that no folder under `matters/` or `matters/_archived/` already uses the slug; a reused slug means asking for another. After a short intake, three files appear: `matter.md` built from a template, `history.md` with one "Opened" entry, and an empty `notes.md`.

**Activation.** The new matter is not yet active, because Claude is told to ask about switching rather than switch on its own. The practitioner runs `switch acme-msa-2026` to set it.

**Working period.** `matter.md` carries the client, counterparty, matter type, key facts and overrides. `history.md` serves as the dated log of events, decisions, drafts and reviews, and `notes.md` takes free-form working notes. An optional `outputs/` subfolder holds skill outputs for the matter. At any point, `list` prints a table of matters with their status and the active flag.

**Stepping away.** For work at practice level only, `none` detaches from the active matter.

**Closing.** Running `close acme-msa-2026` archives the matter by moving its folder to `matters/_archived/acme-msa-2026/`, without deleting it.